Settle events in Claude Managed Agents are events that resolve work already in progress instead of starting new work. There are four: `user.tool_confirmation`, `user.tool_result`, `user.custom_tool_result` and `user.interrupt`. They are the only events accepted by a session that is waiting on the client (`stop_reason: requires_action`) or paused at its budget (`budget_reached`). Async tools relax the first case, where a `user.message` is then usually accepted too.